**What values can `sensitivity_labels.type` take, and what if a new one shows up?**

In an Inference hooks file frame (Claude Enterprise, file checks in beta) there are four. `found` means Microsoft Purview labels are listed in `labels`. `unreadable` means the file can hold a label but Anthropic couldn't read one. `not_applicable` means Anthropic doesn't read labels from this kind of file. `not_checked` means the read was skipped or didn't finish. What each leads to is your policy, but your AI security server's rule must define an outcome for `unreadable` and `not_checked`. Handle any value you don't recognize as `not_checked`, as in this Python snippet, where `frame` is the parsed file frame:

```python
KNOWN = {"found", "unreadable", "not_applicable", "not_checked"}

answer = frame["file"]["sensitivity_labels"]["type"]
if answer not in KNOWN:
    answer = "not_checked"
```